# Design note: an admin view of Claude Tag channel configuration

**Goal.** An internal tool shows administrators which model and which guest policy each Slack channel has under Claude Tag, using the Claude API's beta organization endpoints.

**Data.** The tool reads the `BetaClaudeTagSlackChannel` object, which Set Up Slack Channel (`POST /v1/organizations/claude_tag/slack_channels`) returns. Its `type` is `"slack_channel"`. The `id` field identifies the channel, `created_at` gives the time it was set up, and `slack` holds Slack's own identifiers.

**Stored versus applied values.** The `settings` field has two meanings. It contains what the channel itself stores or, with `include_inherited`, what applies in the channel. The view labels each value using `sources`, which states the settings level (for example the channel or its workspace) that the value comes from.

**Model field.** Administrators enter either a model identifier or the name of a model line, 1 to 128 characters long, and the organization must be entitled to it for Claude Tag. A "clear" action sends null. The help text explains that Claude falls back to the product's default model when no level sets one.

**Guest policy field.** This setting governs what Claude does while a Slack guest is in the channel. The tool offers three options and a clear action that sends null:

- "Answer" sends `{"type": "allow"}`.
- "Do not answer" sends `{"type": "restrict"}`.
- "Answer with this channel's Bundles only" sends `{"type": "channel_only"}`, which limits Claude to the Bundles attached to the channel itself.